A secondhand clothing marketplace has three nightly chores for Claude: describing item photos, summarizing buyer-seller chat threads and writing category blurbs. The developer built three separate submission pipelines, believing that each bulk job must contain only one kind of request.

The Message Batches API on Claude Platform has no such requirement. It processes a group of Messages API requests, called a Message Batch, asynchronously, and each request in the batch is handled independently. For that reason, different types of requests can be mixed within a single batch.

The marketplace can put vision requests for the photos, the chat summaries and the plain text blurbs into one Message Batch, provided the total stays within 100,000 requests and 256 MB. One submission and one polling routine replace the three pipelines.